**Effort levels that depend on thinking in Claude Code**

Turning thinking off in Claude Code can make an effort level unavailable, so the two model settings are not always independent. The condition to notice is the combination: a particular effort level together with disabled thinking. Claude Code treats the result as a request error and reports it with one of two wordings, each with the level's name in place of `<level>`:

```
Effort '<level>' isn't available with thinking turned off on this model
effort '<level>' is not supported when thinking is disabled
```